**A long session that keeps spawning subagents**

A Claude Managed Agents (beta) session whose primary agent delegates again and again can approach the cap of 25 child threads at a time, since finished threads that sit idle still count. Workflow run threads need no attention here: they are exempt from the cap, the server archives them on its own, and clients cannot archive them while the run remains open. For ordinary subagent threads, nothing requires cleanup, but the way to release a finished thread's slot is to archive it.